A volunteer maintainer of an open-source mapping library wants a Managed Agents session to work with his project's code. The repository is public on GitHub, and he has been creating a token only so that the session can mount it.

From version 1.5.0 (2026-09-10), the Anthropic Python SDK supported mounting public GitHub repositories in Managed Agents sessions without an `authorization_token`. On that version or later, he can leave `authorization_token` out when he mounts the library's repository. The change named public repositories only, so it does not extend to the private repository where he keeps drafts.

That release also added auto mode tool permissions for Managed Agents, which he can consider when he sets up tool permissions for the agent. Auto mode tool permissions appeared again among the features of version 1.6.0 (2026-09-15).